An account executive starts Monday with two hundred companies on her list and time to call perhaps fifteen. She wonders whether anything can sort the list for her and help each email say something relevant to the person receiving it.

The G2 listing on the Claude marketplace names both tasks. It says teams can use the G2 MCP server to automatically prioritize accounts, personalize outreach, inform messaging and uncover market trends. The listing describes the result as "turning trusted, first-party buyer data into action," and "trusted" is the listing's own word for that data.

The basis for these uses is what the server supplies: real-time Buyer Intent and review insights from the G2 platform, brought into AI workflows. For the account executive, prioritizing accounts and personalizing outreach are the two listed uses that fit. She adds the plugin with the listing's "Add to Claude" link.